**What a forecast result contains**

An application that displays forecasts from the Ruby weather server in the Model Context Protocol (MCP) tutorial can expect six values per period: `name`, an integer `temperature`, `temperature_unit`, `wind_speed`, `wind_direction` and `detailed_forecast`. The nearest period comes first in the `periods` array, and the enclosing object also reports the `latitude` and `longitude` that the forecast is for. All of these are mandatory under the `output_schema` that the `get_forecast` tool declares with the Ruby MCP SDK, which has one list of required fields per level:

```ruby
# each period
required: ["name", "temperature", "temperature_unit", "wind_speed", "wind_direction", "detailed_forecast"]
# top-level object
required: ["latitude", "longitude", "periods"]
```